**Whichever way I build a Claude agent, I still have to host the runtime myself, don't I?**

*That was my understanding from using the API and SDK, and I've been planning around it.*

That holds for two of the three build paths, but Claude Managed Agents is the exception. With Managed Agents, Anthropic hosts the agent loop, tool execution, and runtime for you, which makes it the path that offloads the most.

Your experience reflects the other two. The Messages API has you write the agent loop and run your own tools and infrastructure, in exchange for the most control. The Claude Agent SDK provides the loop and tool execution, but in a process you operate. If hosting is the part you want to hand to Anthropic, plan around Claude Managed Agents.